A director of operations oversees two factories and dreads answering the same long list of setup questions twice.

Group 6 of the onboarding interview in Anthropic's Claude for Manufacturing plugin begins with "Is this one plant, or several?" For several, the skill tells Claude to get the names and ask which site is the default for a run that does not say. Claude then asks three groups per site, because they are site-scoped: time configuration (group 4), vocabulary and report depth (group 5), and capability profile and machining data (group 7).

The whole interview is not repeated. Claude offers inheritance, so the second plant starts from the first and the director supplies only what differs. The guide's sample wording is: "Brantford — same vocabulary and capability as Fairview, or different? I only need the differences."